**Q: I'm new to the Anthropic Rust SDK. How is the client laid out, and what do I actually pass to a method?**

The Anthropic Rust SDK (`anthropic-sdk-rust`) groups its methods by resource. You first call an accessor on the client, such as `client.messages()`, `client.models()`, `client.files()`, `client.skills()`, `client.user_profiles()` or `client.organization()`, and then call a method on what it gives you. Every method takes a params struct, so `client.messages().create(...)` receives a `MessageCreateParams` and `client.models().list(...)` receives a `ModelListParams`. Awaiting the call gives you that method's response type, which is `Message` in the first case and `Page<ModelInfo>` in the second. Some resources nest further, as in `client.messages().batches()`.